**About 25 seconds per call**

About 25 seconds is the ceiling that the Claude for Manufacturing plugin's CAD adapter reference recommends for any single call to Fusion. Longer jobs are broken into several calls, and toolpath generation is polled over successive calls. The advice accompanies the reference's note on the Fusion connector's 60-second device timeout, which it interprets as an undelivered call rather than one that executed without reporting back.